A developer whose downloaded archive of self-hosted Claude Managed Agents doesn't line up with the Docker Compose quickstart's commands may be holding an older release. In that case, the step to take is requesting the current release from the Anthropic account team, and a running deployment follows the upgrade procedure to reach it. The sign to look for is simple: if the archive has no directory named `compose`, it's an earlier release.